A staff engineer committed the team's agreed Claude Code configuration to each repository, but projects keep drifting as people edit it. He asks the company's administrator for rules that hold no matter what a project or a user has configured.

Managed settings do this for organizations on Team or Enterprise plans. They override both project and user settings, and they apply to Claude Code sessions in the Claude Desktop app. The administrator can place the keys in the organization's managed settings file or push them remotely through the admin console.

A few keys have their own delivery rule. Desktop reads `sshHostCommands` from the managed settings file or MDM policy on the computer and ignores it in server-managed settings. `managedMcpServers` is delivered through Desktop's device management policy or the `desktop` block of a Claude apps gateway policy.